Per-user cost attribution for Claude Tag is a reporting view and doesn't change billing. Grouping the beta cost endpoint of the Claude Enterprise Analytics API by `claude_tag_user_id` shows which Slack user Claude's channel work is attributed to, for showback or chargeback. The channel work itself still bills to the organization's usage balance, not to any user's seat.